**I assume the plugin's skills just trust whatever the AI Governance Currency Watch says, however old it is. Is that right?**

No. The AI Governance Currency Watch (`references/currency-watch.md` in the ai-governance-legal plugin of Anthropic's anthropics/claude-for-legal repository) tells any skill that reads it to check the last-verified date before anything else. If that date is more than 90 days old, the file is to be treated as stale and each entry verified before use. In that case the skill is given wording to say: "The currency watch was last verified [date] — [N] months ago. I'm using it as a checklist of areas to search, not as a source of current status." The version described here carries a last-verified date of 2026-05-10.